Nadia runs a nightly agent on the Claude API that catalogs museum donation records. Each night starts as a new conversation, and she wonders how tonight's run could know that last night's run left notes behind. She was about to write code that announces the saved file names in the opening message.

The Claude API's memory tool (`memory_20250818`) already covers this step. The tool gives the agent a persistent `/memories` directory and auto-injects a system prompt telling it to view that directory before doing anything else. Viewing `/memories` is therefore the default first move in a new session, and that is how the agent discovers notes from earlier sessions.

In the Claude Cookbook context engineering tutorial (March 20, 2026), all three memory sessions opened with `view /memories` on turn 1. Nadia's part is to connect each night's run to the same storage, since an empty directory offers nothing to find.